An invoice-extraction tool built on Claude has a new eval, a script that runs test invoices through the app and grades the extracted fields. The first trial scores 62%. The developer cannot tell whether the app is mediocre or the scoring code is broken.

Two control inputs settle the question: an oracle and a null. The oracle is the set of reference answers, or an input that must pass. The null is empty output or a constant answer. Both go through the whole runner-plus-grader path, so the wiring between the pieces gets exercised as well.

The oracle should score about 100% and the null about 0%. For this tool, the developer submits the hand-labelled invoice fields as the oracle and blank output as the null. If correct fields lose points or blank output earns them, the pipeline needs fixing before the first paid full run.